Enterprise Frontier Safeguards (EFS) gives customers of a Claude-based platform two forms of control over safety data. One concerns custody: EFS suits customers who want to choose who holds the data, which goes to a bucket that the platform or the customer holds. The other concerns review: it suits customers who want the platform's team or their own team, and not Anthropic's, to review what safety monitoring finds. Offering EFS to customers is in beta and takes Anthropic's approval.